Tab completion for slash command arguments arrived in Claude Code 2.1.335. It covers six commands: `/model`, `/effort`, `/mcp`, `/advisor`, `/tui` and `/color`. The same change set a rule for the Enter key. In these six commands, and also in the `/plugin` and `/config` menus, Enter runs what the user typed unless the user has arrowed to a row.